After a week of vacation, Marcus cannot remember which client his regulatory tool was last set to, and he wants one reliable place to check.

The regulatory-legal plugin in Anthropic's claude-for-legal repository has exactly one such place. Its matter-workspace skill treats the `Active matter:` line, under `## Matter workspaces` in the practice-level CLAUDE.md, as the single source of truth for which matter is active. No separate state file exists.

Two subcommands of `/regulatory-legal:matter-workspace` exist to change that line. `switch <slug>` edits it to name the chosen matter by its slug, or short name. `none` detaches from every matter by setting the line to this value:

```
none — practice-level context only
```

Marcus can open the practice-level CLAUDE.md, find the line and read which matter it names, or see that none is set.